The `Downloadable` flag tells Go code whether a file listed for a Claude Managed Agents (beta) session can be fetched. When it is false, a download attempt fails with a 400 error. A loop over the iterator from `client.Beta.Files.ListAutoPaging` in the Anthropic Go SDK therefore tests the flag first and skips those entries before calling `client.Files.Download`.

```go
for files.Next() {
    f := files.Current()
    if !f.Downloadable { // Download fails with a 400 on these
        continue
    }
    resp, err := client.Files.Download(ctx, f.ID, anthropic.FileDownloadParams{})
    if err != nil {
        panic(err)
    }
    resp.Body.Close() // read resp.Body before closing in real code
}
```